During a code review, Dmitri notices that a teammate's integration logs the `id` value from the reply after erasing a Claude project file. The reply holds a second field with an identical value, and he asks which of the two the code should depend on.

The integration calls Delete project document, the Compliance API endpoint of the Claude API that permanently hard-deletes a project document. Its 200 response has this shape:

```json
{
  "id": "id",
  "claude_project_document_id": "claude_project_document_id",
  "type": "claude_project_document_deleted"
}
```

The `id` field is deprecated, and code should read `claude_project_document_id` instead. That field holds the ID of the deleted project document, and `id` always has the same value. Dmitri asks for a one-line change of the key name, and the logged values stay exactly as they were.